So that a staff member can approve listing copy without editing it, the proposal has to be the final text: the item, its intended buyer, and whatever the record marks as notable. Strong wording needs an attribute behind it, and an unsupported superlative is dropped. These standards for titles and descriptions come from the merchant agent's catalog-listings skill, which Anthropic publishes for Claude in the anthropics/commerce-agents repository.